**Q: Do MCP sampling hints need the full, exact model ID? And is the client bound by them?**

Neither. In the model preferences of a Model Context Protocol (MCP) sampling request, `hints` let a server suggest specific models or whole model families. Each hint is treated as a substring that can match model names flexibly, so a short name such as `claude` covers any Claude model. When you list several hints, they are evaluated in order of preference, so put your first choice at the top.

```json
{ "hints": [{ "name": "claude-3-sonnet" }, { "name": "claude" }] }
```

Hints are advisory, and the client makes the final model selection. Sampling itself is deprecated as of protocol version `2026-07-28`, and new implementations SHOULD NOT adopt it.